**Q: A colleague told me Lusha's only audit is SOC 2. Does its Claude marketplace listing show anything beyond that?**

It shows more than your colleague said. According to Lusha's Claude marketplace listing, Lusha is independently audited for four standards: SOC 2 Type II, ISO 27001, ISO 27701 and ISO 42001. The listing also says that Lusha is GDPR certified and CCPA validated. The wording differs by item: "independently audited" covers SOC 2 Type II and the three ISO standards, "certified" applies to GDPR, and "validated" applies to CCPA. These are Lusha's statements about itself in the listing for its B2B contact and company plugin.